Workspace IDs determine where resources belong in Claude Models on Google Cloud (Anthropic managed). Every workspace in the Anthropic organization has an ID of its own, starting with `wrkspc_`. Whichever ID you set for a request names the workspace that owns the resources involved. That rule covers files, skills, batches, Claude Managed Agents sessions and other workspace resources. The ID is part of the request's base URL:

```text
https://claude.googleapis.com/v1/projects/{project}/locations/global/workspaces/{workspace}/invoke
```